The dashboard of a catering-quote tool greets one customer as "TacoTruckDan", while its invoices go to Rivera Catering LLC. The developer has to pick one when describing this customer to Anthropic.

On Claude Platform that description is a user profile, created with `POST /v1/user_profiles`. Its `name` field is optional, but when sent it should hold the end customer's real-world name. For a company, that is the legal name, if you know it, so the invoice name is the right choice. In the Python SDK:

```python
client = anthropic.Anthropic()

profile = client.user_profiles.create(
    name="Rivera Catering LLC",
    external_user_details={"reference_id": "cater-551"},
)
```

One content rule applies to every user profile, whatever the product: don't include protected health information (PHI), because the user profiles API isn't a HIPAA-eligible service.